A file that rotates has to be read each time its contents are needed. That applies to the file holding a Sign in with Claude app's client assertion, the short-lived JSON Web Token it presents to `auth.claude.com`. A Python back end following Anthropic's example for this beta Claude Platform feature therefore loads the token fresh per call, with `os` and `pathlib.Path`:

```python
Path(os.environ["CLIENT_ASSERTION_FILE"]).read_text().strip()
```

The path comes from the environment variable `CLIENT_ASSERTION_FILE`, which the developer sets to the location of the JWT file.